Twenty tasks out of 50 is the cut made to save time in a live model sweep at the Code with Claude conference. The 20 are stratified by difficulty, with the ranking based on a Haiku baseline pass rate measured over 3 trials. They come from the airline domain of Sierra's tau2-bench, the stand-in eval for the "Picking the Right Model" workshop.